Requests to `claude-fable-5`, `claude-fable-5-1` or `claude-fable-5-2` can include a JSON schema that the answer then follows. The Mythos family offers this too, on `claude-mythos-5`, `claude-mythos-5-1`, `claude-mythos-5-2` and `claude-mythos-preview`. A developer who needs an API-formatted JSON body from any of these seven models uses the stable Claude Platform feature named structured outputs.